**Q: No messages in Claude Desktop, no `desktop_local_policy_check_failed` events on our collector. So the whole policy is enforced, correct?**

Not necessarily. The on-device check in Claude Desktop 5.1231.0 or later asks Claude Code whether it applies the managed policy values that Claude Desktop sent. The check passes when Claude Code applies at least one of those values, not necessarily all of them. Even with no message in a Code session and no event on your collector, Claude Code can still leave out part of your organization's policy. The event can also be absent for configuration reasons: it is sent only when `otlpEndpoint` is set and `otlpDesktopLogLevel` isn't `off`.